**Answering Claude's questions automatically from a Claude Code hook**

*Our team always picks React. Can a hook reply to Claude's framework question so nobody has to click?*

Yes. Claude Code's `AskUserQuestion` tool, which shows multiple-choice questions, accepts an optional `answers` object that maps each question's text to the chosen option label. For a multi-select question, the labels are joined with commas. Your `PreToolUse` hook returns `answers` inside `updatedInput`, together with `permissionDecision: "allow"`. Since `updatedInput` replaces the whole input object, send the original `questions` array back as well:

```json
{
  "hookSpecificOutput": {
    "hookEventName": "PreToolUse",
    "permissionDecision": "allow",
    "updatedInput": {
      "questions": [{"question": "Which framework?", "header": "Framework", "options": [{"label": "React", "description": "Component library"}, {"label": "Vue", "description": "Progressive framework"}], "multiSelect": false}],
      "answers": {"Which framework?": "React"}
    }
  }
}
```